The subagent's stream is where a server-written result lands for a subagent's call that waits on the developer. This applies to Claude Managed Agents (beta) sessions with async tools and more than one thread. The call itself travels differently: it reaches the primary thread's stream immediately. When the server closes the call or the developer denies it, the primary thread's stream also receives a copy of the error result.